The usage dashboard looked broken to Tomás, an engineer who tracks API spend. An agent had clearly worked through a long context, yet the input column showed a few hundred tokens.

Nothing is broken when prompt caching is on in the Messages API. `usage.input_tokens` then counts only the uncached billed input. Most of the actual context arrives as cache reads, reported separately in `usage.cache_read_input_tokens`.

The Claude Cookbook's agentic search demo, run with the Python SDK on `claude-sonnet-5-5`, shows the effect: three questions totalled 624 input tokens against 21,863 output tokens. A separate single-question run reported 130 input tokens beside 39,703 cache-read tokens. Tomás should log both fields, as the notebook does with `result`, the dictionary that its agent function returns for one question:

```python
print(
    f"tokens: in={result['usage']['input_tokens']:,} out={result['usage']['output_tokens']:,} "
    f"cache_read={result['usage']['cache_read_input_tokens']:,}"
)
```